**Timeline: the maturing of JAKALA's AI Factory**

The AI Factory is the integrated delivery model of JAKALA, a data and AI company based in Milan. It combines proprietary data infrastructure, in-house AI products, and production agents in one governed engagement, with Claude as the reasoning engine. Anthropic's case study of JAKALA describes how it developed.

**First agent.** JAKALA's first production agent took about a quarter to move from design to live client deployment.

**Second agent.** The next one took half that time.

**Fifth iteration.** The team had arrived at a repeatable pattern, which now ships new production agents into client environments in weeks.

**Alongside the build work.** Approval timelines shortened too. Marco Di Dio Roccazzella, Global Managing Director of JAKALA's Data and AI Business Line, said most enterprise clients had already settled AI procurement, security review, and data-governance frameworks around AWS or GCP. "Going through Bedrock or Google's Agent Platform meant we inherited those controls," he said. "In regulated verticals, this collapsed a process that historically took months into weeks."

**Beyond marketing activation.** JAKALA has begun extending the AI Factory into Ardian's private equity operations, where Claude is applied to due diligence and portfolio company management workflows. Adoption is underway at additional European private equity firms.

**At the time of the case study.** Di Dio Roccazzella said that AI at JAKALA "is not a pilot anymore" and called it "the default operating mode of the company."

**The stated roadmap.** In his account, the plan is not about adding more AI to JAKALA. The goal is to make the AI Factory "the reference operating model for enterprise AI transformation in Europe."